**The `0x00` and `0x01` hash prefixes**

`0x00` and `0x01` are the prefix bytes that RFC 6962 hashing uses in the Merkle tree of an organization's Access Transparency transparency log, a beta feature read through Anthropic's Compliance API. A leaf, the entry for one logged event, is hashed with `0x00` in front. An interior node, which joins a left and a right child hash, is hashed with `0x01` in front.

```text
leaf hash     = SHA-256(0x00 || entry)
interior hash = SHA-256(0x01 || left || right)
```

The leaf prefix sits outside the entry. The entry begins with its own schema-version byte, either `0x01` or `0x02`.